Residents ask a city's waste-collection assistant short questions such as "where do paint cans go?", and the app retrieves sorting rules for Claude to answer from. One shared Python helper turns both rules and questions into vectors, passing only the text and model name. The retrieved rules are sometimes off target.

This is retrieval-augmented generation (RAG) using embeddings from Voyage AI, a third-party provider, because Anthropic offers no embedding model. For every retrieval task, Voyage AI's `input_type` parameter should state what the text is: `"document"` for stored content and `"query"` for the question. It should not be omitted or set to `input_type=None`. Marking the role can yield better dense vector representations, which can improve retrieval quality.

```python
import voyageai

vo = voyageai.Client()
rules = ["Take paint cans to the hazardous waste depot."]
rule_embds = vo.embed(rules, model="voyage-4", input_type="document").embeddings
q = vo.embed(["where do paint cans go?"], model="voyage-4", input_type="query").embeddings[0]
```